**`tool_result`-only messages after a `tool_use` stop**

`tool_result` blocks are the only content allowed in the next user message when a Claude API response stops with `stop_reason` `tool_use` and a server tool is still waiting to run. Send one for each client `tool_use` block. Anything placed after them keeps the server tool from running and causes the error `was found without a corresponding ... block`. If that error instead ends by reporting a tool that wasn't provided or isn't available, the missing tool definition is the case that applies.